# Choosing a Pattern for a Claude Code Plugin Command

The file `plugin-commands.md`, part of the command-development skill in the plugin-dev plugin of Anthropic's claude-plugins-official repository, offers ten example slash commands: simple plugin command, script-based analysis, template-based generation, multi-script workflow, configuration-driven deployment, agent integration, skill integration, multi-component workflow, validated input command and environment-aware command. This guide covers four of them. In the snippets, `$1` is the command's first argument, `@` references a file, and `${CLAUDE_PLUGIN_ROOT}` supplies a portable path to the plugin's files.

**When the output should follow a standard format,** use template-based generation. `commands/gen-api-docs.md` references a plugin template next to the user's file and asks for API documentation in the template's format:

```markdown
Template structure: @${CLAUDE_PLUGIN_ROOT}/templates/api-documentation.md

API implementation: @$1
```

**When settings differ by environment,** use configuration-driven deployment. Placing the argument inside the path selects the config file dynamically:

```markdown
Deployment configuration for $1: @${CLAUDE_PLUGIN_ROOT}/config/$1-deploy.json
```

**When several scripts feed a single report,** use script-based analysis. `commands/full-audit.md` sets `allowed-tools: Bash(*)` and `model: sonnet`, runs each plugin script under its own label, and then has Claude merge the results:

```markdown
**Performance analysis:**
!`bash ${CLAUDE_PLUGIN_ROOT}/scripts/perf-analyze.sh $1`
```

**When the task is complex and the plugin has an agent for it,** use agent integration. The prompt names the agent that should take over, as `commands/deep-review.md` does:

```markdown
Initiate comprehensive code review of @$1 using the code-reviewer agent.
```

A note at the end of that command says the Task tool is what launches the plugin's code-reviewer agent.